**Preventing subagents from spawning more subagents (Claude Agent SDK)**

Three layers of subagents can form beneath the main agent by default, and Claude Code blocks those on the lowest layer from spawning others with the Agent tool. An application that wants only one layer, with no subagent using the Agent tool to start another, lowers the limit to `"1"`. The setting is the environment variable `CLAUDE_CODE_MAX_SUBAGENT_SPAWN_DEPTH`, passed through the `env` option. In TypeScript it looks like this:

```typescript
env: {
  ...process.env,
  CLAUDE_CODE_MAX_SUBAGENT_SPAWN_DEPTH: "1",
},
```

Upgrade to TypeScript SDK v0.3.219 or Python SDK v0.2.127, or a later release, before depending on it.